Maintaining compliance shouldn't hinge on whether a customer's key is usable, so Claude Platform keeps three kinds of data outside that key. Anthropic's key encrypts them instead, including for organizations on customer-managed encryption keys (CMEK). The three are telemetry network traffic (OpenTelemetry is an example), audit logs, and the Activity Feed.